**Q: How should the bullets on the first page of an initiating-coverage report be built? I've never seen this format before.**

The initiating-coverage skill's report template, in the equity-research plugin of Anthropic's anthropics/financial-services repository, asks for 3-4 bullets on the Page 1 Investment Update, with the fourth marked optional. Each one starts with the ■ character, then a bold topic header capturing the main point, then 3-5 sentences of regular text with specific numbers, comparisons and analysis. The template shows the pattern like this:

```
■ **[Second Topic Header].** [3-5 sentences of detailed explanation...]

■ **[Fourth Topic Header - Optional].** [3-5 sentences of detailed explanation...]
```

Its sample bullet, about a company called Acme Health, uses the header "Vertical SaaS leadership and regulatory moat should enable $50bn+ TAM by 2030." TAM stands for total addressable market.